To call Canva's REST API, a client sends requests to `https://api.canva.com/rest/v1` with an OAuth 2.0 Bearer token. The token needs `design:content:read` and `design:content:write` for designs, and `asset:read` and `asset:write` for assets. A fifth scope, `brandtemplate:content:read`, applies only to Canva's Enterprise tier. These connection details come from the Canva Connect API reference that Anthropic ships with the canva-creator skill of its small-business plugin, in the GitHub repository anthropics/knowledge-work-plugins.